**Q: Five internal teams use our assistant. To keep their memories apart, must I clone the agent definition five times?**

One agent configuration is enough. In Claude Managed Agents, memory stores (beta) are attached to sessions rather than baked into the agent, so you can create a store for each team and pass the right `memory_store_id` in `resources` whenever a session is created. The same approach works with one store per end user or per project, whichever matches how your product is organized.

Separate stores also get separate lifecycles. A team's store outlives any individual session, so what the agent recorded on Monday is available to a new session on Friday. If one team disbands, you can archive its store on its own schedule.